# Design note: a gateway that is safe for preserved thinking

**Scope.** This note covers any library, proxy or gateway that forwards requests to the Claude API.

**Background.** Preserved thinking binds each `thinking` block to the conversation before it, and the API's prefix check fails a replayed block when that conversation was edited. Anything the intermediary rewrites counts as an edit, and it is one that its users can neither see nor fix. The design therefore keeps the caller's request intact.

**Pass the controls through.** The caller's `anthropic-beta` values and `thinking.block_binding` go upstream unchanged. The response field `input_transformations`, which reports drops and needs the beta `thinking-binding-controls-2026-08-01`, goes back to the caller. Check the options schema as well. One that rejects unknown keys prevents a caller from choosing `prefix_mismatch_behavior: "drop_block"`, the setting that lets a request succeed by discarding the invalid block.

**Leave system messages in position.** A `role: "system"` message stays where the caller placed it. Lifting it into the top-level `system` field invalidates every thinking block in the conversation.

**Disable tools with `tool_choice`.** When tool use has to be off for a request, the gateway keeps the `tools` array and adds this field:

```json
{"tool_choice": {"type": "none"}}
```

The `tool_choice` parameter is outside the compared prefix today. Removing `tools` is never the way to switch tool use off.

**Keep the 400 visible.** A gateway may contain code that catches the preserved-thinking 400, strips thinking and retries on the caller's behalf. Such code writes a log entry saying that it did this, so the failure is not hidden.